The Explanatory Output Style plugin for Claude Code can be managed in three ways, as its README lists them. Disabling the plugin keeps the code installed on the device. Uninstalling it removes the code from the device. Updating it means creating a local copy of the plugin in order to personalize it, and for that step the README hints that users can ask Claude to read https://docs.claude.com/en/docs/claude-code/plugins.md and set it up.